**Telling a failed event from an ended subscription on an MCP stream**

Two notifications on an MCP push stream share one payload shape, an `error` object plus a subscription identifier:

```
{error: {code: integer, message: string, data?: object}, _meta: {"io.modelcontextprotocol/subscriptionId": string | integer}}
```

Because the payloads match, the method name carries the difference in the Events extension (SEP-3415, created 2026-10-05). A failure of one event is reported as `notifications/events/error`. When the subscription itself is over, and the client SDK SHOULD drop it and tell the application, the method is `notifications/events/terminated`.